A logistics company keeps its shipment-tracking tools on a server inside the corporate network. Dispatchers currently copy tracking results out of an internal dashboard and paste them into claude.ai conversations, and the platform engineer wants Claude to look things up itself even though the server is private.

If the tools are exposed as a Model Context Protocol (MCP) server and the company is on the Claude Enterprise plan, an MCP tunnel fits. In Claude Enterprise, a tunnel lets the organization add a private MCP server as a custom connector, and members can then use that server from claude.ai. The work is shared: an Owner creates the tunnel in **Organization settings > Tunnels**, the infrastructure team runs the tunnel stack in the company network, and the Owner adds the connector. Anthropic must first turn tunnels on for the organization.